**Q: What does a workflow instruction in CLAUDE.md actually look like? Example, please.**

Anthropic's November 25, 2025 guide to CLAUDE.md, the project context file that Claude Code loads into each conversation, gives this template:

```
1) Before modifying code in the following locations: X, Y, Z
	- Consider how it might affect A, B, C
	- Construct an implementation plan
	- Develop a test plan that will validate the following functions...
```

The letters are placeholders. X, Y and Z stand for the code locations the rule covers, while A, B and C stand for other parts a change might affect. The trailing ellipsis is where the functions to validate are listed. Filled in, the instruction has Claude consider the impact, construct an implementation plan and develop a test plan before it modifies code in those locations.